# Questions about platform differences for Claude Fable 5.2

**My Claude Fable 5.1 integration uses the `computer_20251124` tool. Will it work on Claude Fable 5.2?**

It keeps working on Amazon Bedrock and nowhere else. On all other platforms, declaring `computer_20251124` in a request to Claude Fable 5.2 or Claude Mythos 5.2 yields a 400 `invalid_request_error`. Those models support computer use through the `computer_toolset_20260801` toolset. Claude Fable 5.1 accepts the toolset too, alongside the earlier tool, which needs the `computer-use-2025-11-24` beta header.

**How do I send the earlier tool on Amazon Bedrock?**

With the InvokeModel API, the beta name belongs in the `anthropic_beta` array inside the request body. This works for both Claude Fable 5.2 and Claude Mythos 5.2:

```json
{
  "anthropic_beta": ["computer-use-2025-11-24"]
}
```

**Which header enables mid-conversation tool changes?**

This beta feature adds or removes tools in a `role: "system"` message so that `tools` stays unedited. Send `inline-tools-2026-09-15` on the Claude API, Claude Platform on AWS, Microsoft Foundry and Claude Models on Google Cloud (Anthropic managed). For changes that name a tool by reference, `mid-conversation-tool-changes-2026-07-01` works on the platforms that support that header.

**Where does Claude Fable 5.2 have fast mode?**

Messages API requests can use it on the Claude API, on both the Anthropic managed and the Google managed versions of Claude Models on Google Cloud, and on Claude in Microsoft Foundry. In Foundry, it covers deployments hosted on Anthropic and uses the dedicated model ID `claude-fable-5-2-fast`.

**Does Claude Mythos 5.2 have fast mode as well?**

Yes, it is available for Claude Mythos 5.2 in Messages API requests. Check platform availability for that model separately.